**Is there a way to get Claude to set an actual alarm on my phone, rather than just telling me to remember something?**

Yes, if the phone is an iPhone. Superclock is a plugin listed in the Claude marketplace, and its listing describes it as "Real alarms on your iPhone, set from a conversation." You ask for the alarm while chatting with Claude, and Superclock sets it on the iPhone itself. The listing has an "Add to Claude" button for adding the plugin. Superclock's setup involves connecting it and then checking that an iPhone is signed in, so the phone needs to be signed in to Superclock for alarms.